**I'm new to the Feature Development Plugin. Could you walk me through what happens, start to finish, when I run its command?**

The plugin's `/feature-dev` command, from the anthropics/claude-plugins-official repository, moves through seven phases in a fixed order:

1. Discovery
2. Codebase Exploration
3. Clarifying Questions
4. Architecture Design
5. Implementation
6. Quality Review
7. Summary

The approach behind that order is stated at the top of the command prompt: understand the codebase deeply, find and ask about every underspecified detail, design elegant architectures, and then implement. Building the feature is the fifth phase, so four phases of understanding, questioning and design come before it.